A `tool_result` block delivers a tool's output to Claude through the Messages API. It is placed in the `content` array of a message whose role is `user`. The block's `tool_use_id` identifies the call being answered, and its own `content` holds the output, here a weather forecast.

```json
{
  "role": "user",
  "content": [
    {
      "type": "tool_result",
      "tool_use_id": "toolu_01T1x1fJ34qAmk2tNTrN7Up6",
      "content": "Morning fog, then sun. High of 64°F, wind 15 mph."
    }
  ]
}
```